Anthropic Sandbox Runtime (srt) relies on a different mechanism on each of its three platforms. On macOS it uses `sandbox-exec` with custom profiles and needs no additional dependencies. On Linux it uses `bubblewrap` (bwrap) for containerization. Windows support is alpha and works through a bundled helper, `srt-win.exe`, also with no additional dependencies.